Priya, a freelance grant writer, has spent most of an afternoon drafting a funding proposal with Claude. Between two revisions, a short notice appears: "Approaching 5-hour limit." Her messages are still going through, and she wonders whether something is broken.

What she sees is Claude's usage limit warning. Claude measures plan usage within a five-hour session, and it shows this warning when a user is getting close to the plan's limit for that session. The warning comes before the limit is reached, so Priya still has some room. If she does hit the limit afterward, Claude shows a separate blocking message instead. She decides to spend her remaining messages on the budget narrative, the part due first, and to look at the Claude Help Center article "Usage limit best practices" for ways to get more from her usage.